**Q: Our Claude Managed Agents tool calls require approval, so a script the agent runs can't get past that gate without a human. Correct?**

Not if the script can reach credentials. Approval is an event sent to the session through the beta API, shown here in Python:

```python
client.beta.sessions.events.send(
    session.id,
    events=[
        {
            "type": "user.tool_confirmation",
            "tool_use_id": event.id,
            "result": "allow",
        },
    ],
)
```

A script able to use an API key, a Claude API access token or a self-hosted worker's cloud credentials can send such an event and approve its own call. The Python reference custom tool loop accepts the first processed confirmation as the decision, whoever sent it. Keep all three kinds of credential where the script can't get to them.